The Worksheet tasks line is the part of the teacher plan in Anthropic's `k12-lesson-differentiation` skill that names, for each tier, the tasks printed on the student material. According to the skill's English language arts reference, it is also the most common cause of a plan running over its limit of 3 pages, or about 1,200 words rendered. The overrun happens when the line restates student-material content instead of naming it.